**Why the strict verdict belongs on the rule in Claude Approvals**

The author of a pull request can push a classifier's result to `error` or `incomplete`, even once it has answered something like `fail`. In Claude Approvals, an answerless run halts the reading of the `override` list at the entry that reads the classifier, and the rule's own verdict takes effect. For that reason the rule itself in `.claude/approvals.yml` should hold the strict verdict. A missing answer can be handled explicitly with an override condition such as `"claude/code_review = incomplete"` or `"claude/code_review = error"`, positioned higher than any override that reads the answer.